`whiteboard:read:list_whiteboards` and `whiteboard:read:whiteboard` are OAuth scopes, meaning named permissions on an access token, used with Zoom Whiteboard MCP (Model Context Protocol). The Whiteboard MCP reference in the partner-built Zoom plugin for Claude says that the required user OAuth scope set includes both of them. That requirement is stated for the tools `list_whiteboards` and `get_a_whiteboard`.